Sandbox image inspection is not a service Anthropic performs for self-hosted Claude Managed Agents (beta). Neither the image nor the runtime is examined, which has two consequences: Anthropic cannot verify your worker build, and it cannot detect a supply-chain compromise in the image. Image quality and runtime hardening are yours to handle, through practices such as dropping unnecessary Linux capabilities, running as a non-root user and using a read-only root filesystem.